**New platform engineer, and I've inherited "Claude Code analytics" as a project. What is that API meant to be used for?**

The Claude Code Analytics Admin API helps an organization monitor, analyze and optimize its adoption of Claude Code, using daily aggregated usage metrics. Five uses are typical:

- **Developer productivity analysis:** sessions, lines added and removed, commits and pull requests created with Claude Code.
- **Tool usage metrics:** acceptance and rejection rates for Edit, MultiEdit, Write and NotebookEdit.
- **Cost analysis:** estimated costs and token usage per Claude model.
- **Custom reporting:** exported data for executive dashboards and management reports.
- **Usage justification:** metrics that support and expand adoption internally.

All of these need Admin API credentials.